**Claude Opus 5 as it launched: a textbook profile**

Anthropic released Claude Opus 5, model ID `claude-opus-5`, on July 24, 2026, and described it as a step-change improvement over Claude Opus 4.8. The price did not rise with the capability: Claude Opus 5 cost $5 / $25 USD per million tokens (MTok), the same as Claude Opus 4.8. Its context window was 1M tokens, a figure that served as both the default and the maximum, and its output limit was 128k tokens. Developers could reach it through the Claude API, Claude in Amazon Bedrock, Claude Platform on AWS, Claude Models on Google Cloud (Google managed), and Claude in Microsoft Foundry.

Two controls shaped the model's behavior. Thinking was on by default. Effort was the primary way to steer it, and Claude Opus 5 supported all five levels: `low`, `medium`, `high`, `xhigh`, and `max`, with `max` intended for capability-critical work. The two controls interact. Claude Opus 5 accepts `thinking: {"type": "disabled"}` only when effort is `high` or lower, and the same setting at `xhigh` or `max` produces a 400 error. This restriction was a breaking change from Claude Opus 4.8, so requests carried over from that model need checking.

Other parts of the platform moved toward the new model within two weeks. Dreams, a research preview, added Claude Opus 5 to its supported models on August 1, 2026. Four days later, on August 5, Claude Opus 4.1 (`claude-opus-4-1-20250805`) was retired, and Claude Opus 5 was named as the recommended upgrade. From that date every Claude API request to Claude Opus 4.1 returned an error. Researchers who still needed the older model could ask for ongoing access through the External Researcher Access Program.